**Aren't "catalog" and "config" just two names for the same file in the MCP Inspector? And how else can I configure it?**

They are distinct. The MCP Inspector treats catalog files and config files as separate things, and there are separate `--catalog` and `--config` flags. Beyond files, you configure it with per-client flags and environment variables. "Per-client" matters: the `mcp-inspector` launcher owns only the mode flag (`--web`, `--cli`, or `--tui`) and `-h`/`--help`. Other flags, such as `--catalog`, `--config`, `--server-url`, and `--transport`, are defined by each client, and the sets differ between clients. To see the CLI's full flag reference, run:

```bash
mcp-inspector --cli --help
```

One example of an environment variable is `MCP_AUTO_OPEN_ENABLED=false`, which stops the web client from opening your browser.